**Turning good test answers into something reusable**

Suppose Claude in Claude Cowork has given good answers to three test questions for an internal engineering agent: a how-to, an ownership lookup and a metric why. To keep that work for later use, ask Claude to make what has been done in the task so far into a skill, and give it a name. Check the result and confirm it is saved, since Claude may or may not have saved it. In this example the skill's name is `/ask-the-company`.